AWS event-stream encoding, as opposed to SSE streaming, is the format used by one of the Amazon Bedrock endpoints for Claude. An engineer who inherits a codebase and finds `InvokeModel` or `Converse` calls to Claude models is looking at that endpoint, since those two APIs are the ones it provides. Its name is `bedrock-runtime`.